**Our Claude bill keeps climbing. Does Anthropic say anything about cutting it without getting worse results?**

It does. Lance Martin's article "Reducing cost and improving performance with Claude Platform", published by Anthropic on September 8, 2026, reports that many applications on Claude Platform can cut costs without giving up performance. It names three fixes. The first is to maximize the prompt cache hit rate, meaning the share of input that is read back from saved state instead of being recomputed. The second is to remove anti-patterns from prompts when upgrading to frontier Claude models. The third is to calibrate effort, the setting that tells Claude how hard to work, to the task. Anthropic put this guidance into the claude-api skill, which is used in Claude Code.